**Q: Can I have Claude push corrections or my own results into Open Targets through the connector? And am I only seeing a subset of the data sources?**

No on both counts. The Open Targets connector for Claude exposes the Open Targets Platform GraphQL API as read-only, so Claude can query the Platform and retrieve data, but it cannot write, edit or add records there through this connector. As for coverage, the connector includes all of the sources that the Open Targets Platform documentation lists. If you want to know which datasets could be behind an answer from Claude, that documented list of sources is the place to check.